**Q: I'd like to work through the Claude Cookbook guide on Programmatic Tool Calling. My machine has Python 3.9 and an Anthropic SDK I installed a while ago. Good enough?**

Python 3.9 is too old, and the SDK may be as well. The Claude Cookbook tutorial on Programmatic Tool Calling (PTC, where Claude writes code that calls tools in the Code Execution environment), published November 24, 2025, requires:

- Python 3.11 or higher
- An Anthropic API key
- Anthropic Python SDK version 0.72 or later

Its code sets the model like this:

```python
MODEL = "claude-sonnet-4-6"
```

You should also be comfortable with Python fundamentals (async/await, functions and basic data structures) and have a basic understanding of agentic patterns and tool calling.